# Questions and answers: quizzes, RAG and MCP in "Building with the Claude API"

**How many quizzes does the course have?**
The Claude Academy course "Building with the Claude API" has eight. Seven close teaching sections, on accessing Claude with the API, prompt evaluation, prompt engineering techniques, tool use with Claude, features of Claude, Model Context Protocol, and agents and workflows. The eighth is the Final Assessment.

**What comes after the Final Assessment?**
A completion badge is the last item in the course outline.

**What does the RAG and Agentic Search section teach?**
RAG is short for Retrieval Augmented Generation, and the first of the seven lessons introduces it. The others are Text chunking strategies, Text embeddings, The full RAG flow, Implementing the RAG flow, BM25 lexical search, and A Multi-Index RAG pipeline. No quiz is listed for this section.

**What is in the Model Context Protocol section?**
MCP gets ten lessons and a quiz. Introducing MCP, MCP clients and Project setup come first. Defining tools with MCP, The server inspector and Implementing a client follow. Resources take two lessons, one on defining them and one on accessing them. Prompts also take two: Defining prompts, and Prompts in the client.

**Which of the two sections comes first?**
RAG and Agentic Search is earlier. Features of Claude sits between it and the Model Context Protocol section.